**What is `inline-tools-2026-09-15` good for in a long-running agent?**

Under preserved thinking, that Claude API beta lets you redefine a tool without renaming it. On models such as Claude Mythos 5.2, Opus 5.5+ and Claude Haiku 5.5, every `thinking` block is tied to the tools that preceded it, so rebuilding a same-name tool's description or schema mid-conversation invalidates later reasoning.

With the beta on, a `tool_addition` (the append-only way of adding a tool) can carry a new definition for a tool name that already exists. No other append-only form exists for a same-name description or schema change. Without the beta, you either keep the first-sent bytes for the whole conversation and live with the stale definition, or offer the changed text under a new name.